**We use Keycloak for an MCP server behind an MCP tunnel in Claude Enterprise. I was going to edit the metadata documents to point Claude at a tunnel hostname. Any reason not to?**

Yes. Keycloak adds its own issuer to the redirect after sign-in, and an authorization server that does so calls for **Tunnel OAuth configuration**, where a connector setting holds the URLs. What you planned is the other method, split metadata.

Tunnel OAuth configuration is also the choice in any of these cases, which concern the authorization server's metadata and the MCP server's `/.well-known/oauth-protected-resource`:

- Clients on your own network read either document to sign in.
- You can't edit both documents.
- You'd rather keep tunnel hostnames out of them.

It needs a new connector, so connected members must connect again.